Route setters at a climbing gym chain keep every wall and grade in one long data file. An agent on Claude Fable 5.1 updates it, and regrading a single route makes the agent retype the whole file. The developer's workaround, splitting the file into fragments before each request, has become a chore.

A two-sentence instruction from Anthropic addresses this tendency of Claude Fable 5.1 directly:

```text
The number of tokens used to edit files is best minimized, all else being equal. Therefore, when it will not affect the end result, try to surgically edit a file rather than rewrite the entire thing.
```

Append it to either the system prompt or the first user message. With it in place, Claude Fable 5.1 behaves like Claude Fable 5, which is less prone to whole-file rewrites, on small and medium changes such as a regraded route.